**Q: Zoom authorization code: single use?**

Yes. The oauth skill in the partner-built Zoom plugin, which lives in Anthropic's knowledge-work-plugins repository, describes the Zoom OAuth authorization code as one-time use: it becomes invalid after the exchange.

The code is a temporary value whose job is to be exchanged for an access token, the credential that authenticates API requests. The skill gives it a lifetime of 5 minutes, much shorter than the 1 hour that the resulting access token lasts. It also lists the code as used in User OAuth and Device Flow only, so the skill's other two flows, S2S OAuth and Chatbot, don't involve one.